When retrieved data points one way and the advisor model points another, the executor doing the task should raise the conflict in one further call, worded like this:

```text
I found X, you suggest Y, which constraint breaks the tie?
```

Switching silently is ruled out. Otherwise the advice carries serious weight: a step that fails in practice or primary-source evidence against a specific claim justifies adapting, and a self-test that passes does not prove the advisor mistaken. Claude Haiku 4.5 executors get these instructions for the Claude API's advisor tool (beta) through Anthropic's alternative Haiku prompt for predominantly coding or write-task work.